`excludedCommands` and `network.allowedDomains` are examples of lists inside the Claude Code managed `sandbox` block. On v2.1.283 or later, when one entry in such a list is invalid, Claude Code drops that entry and keeps everything else in the list. The list doesn't apply at all in two situations: when its value isn't an array, and when none of its entries is valid. This handling covers `sandbox` lists outside `credentials`.